Rosa maintains a shared Linux workstation where several analysts run Claude Code. She wants every piece of work to happen in the terminal session that started it, with nobody sending whole sessions off to run out of sight.

The Claude Code environment variable `CLAUDE_CODE_DISABLE_AGENT_VIEW` fits. Set to `1`, it turns off background agents and agent view together: the `claude agents` command, the `--bg` flag, the `/background` command, and the on-demand supervisor, which is the component that stops, restarts and updates background session processes.

Each analyst can add this line to `~/.bashrc` so that it applies to every session:

```bash
export CLAUDE_CODE_DISABLE_AGENT_VIEW=1
```

If Rosa would rather use a setting than a variable, `disableAgentView` is the equivalent.